A new hire at a ski-resort software vendor is tidying the repository that defines the company's Claude Platform agents. She finds a `.tfstate` file tracked in Git and a CI job that leaves saved plans where the whole company can download them, and she asks which of these needs fixing.

Both do. For infrastructure managed with the Anthropic Terraform provider (`anthropics/anthropic`), `.tfstate` files, which hold Terraform's state, must never be committed. State belongs in a remote backend that is encrypted, versioned, access-logged and access-controlled, has locking, and is readable only by the pipeline that applies it.

The CI artifacts need the same care. Saved plans, along with any state or plan artifacts in CI, are to be handled as secrets. One reason is that a saved plan records the value of every variable not declared with `ephemeral = true`.